A conversation sent to Claude Sonnet 5.6 has to finish on a user message. If the final entry in `messages` is an assistant turn, the Claude API responds with status 400 and the text `This model does not support assistant message prefill. The conversation must end with a user message.` This is a breaking change for applications migrating from Claude Haiku 4.5, Claude Sonnet 4 or Claude Sonnet 4.5 that use the technique, which is called assistant message prefill.